# Exposure analysis: what a stolen Compliance Access Key could do

A Compliance Access Key authenticates calls to the Claude Compliance API, and its scopes set the damage that a leak could cause. Three scopes deserve attention before a Claude Enterprise owner selects them.

**`read:compliance_user_data`.** Whoever holds the key can read chats, messages, files, projects, session metadata, session transcripts, organization users, user preferences, and group members. The reach is complete within the key's coverage: every chat, file, project, and session transcript in each covered organization is readable, even content that the primary owner has never seen.

**`delete:compliance_user_data`.** The holder can delete user chats, files, projects, and code artifacts, and the deletion is permanent. An eDiscovery tool whose job ends at reading chats and files has no use for this scope.

**`read:compliance_org_data`.** The name points to organization-level data, yet the scope also works through the Admin API. There it reads the organization's plugins and plugin marketplaces, members' personal plugins and the files in them included. It reads connectors and members' connector requests (in beta) as well. Members are identifiable in these reads, which carry user IDs and in some cases names and email addresses.

Two controls follow from this list:

1. Grant each key the smallest set of scopes that its integration needs.
2. Where one workflow reads and also deletes, issue two keys and split the scopes between them.

| Design | Result if the key used for reading leaks |
| --- | --- |
| One key with read and delete scopes | Data can be read and permanently deleted |
| A read key plus a separate delete key | Data can be read but not deleted |